Three colleagues at a software startup each want charts, but they start from different places. The sales manager's numbers sit in a database table, the support lead has an exported file, and the founder has no data yet.

The example requests for the `/build-dashboard` command in Anthropic's data plugin (knowledge-work-plugins repository) cover all three data sources. One points to an orders table:

```
/build-dashboard Monthly sales dashboard with revenue trend, top products, and regional breakdown. Data is in the orders table.
```

Another works from pasted CSV data:

```
/build-dashboard Here's our support ticket data [pastes CSV]. Build a dashboard showing volume by priority, response time trends, and resolution rates.
```

The third asks for a template built with sample data:

```
/build-dashboard Create a template executive dashboard for a SaaS company showing MRR, churn, new customers, and NPS. Use sample data.
```

When there is only a description and no data, the skill's workflow creates a realistic sample dataset, notes in the dashboard that it uses sample data, and gives instructions for swapping in real data.